**Finding every advisor consultation in a Managed Agents session**

Before pricing the times a working model consulted its advisor model, you need the id of each consultation's thread. The Claude Managed Agents beta announces every new thread with a creation event, and the advisor's threads carry the reserved roster name `anthropic.advisor`. This Python SDK loop gathers them for an existing `session`:

```python
import anthropic

client = anthropic.Anthropic()
BETAS = ["managed-agents-2026-04-01"]
ids = []
for ev in client.beta.sessions.events.list(session.id, limit=1000, betas=BETAS):
    if ev.type == "session.thread_created" and ev.agent_name == "anthropic.advisor":
        ids.append(ev.session_thread_id)
```

The ids come from `session_thread_id` on `session.thread_created` events, read through `client.beta.sessions.events.list`.